**Thinking settings belong to the cached prompt**

Thinking settings on the Claude API count as part of the cached prompt. Moving a request from extended thinking (`"enabled"` with `budget_tokens`) to adaptive thinking (`"adaptive"`) alters those settings, so the first request sent after the switch misses the prompt cache. The reverse holds too: on Claude Opus 4.6 or Claude Sonnet 4.6, rolling back by restoring the budget between turns makes the next request miss the cache.